**Code review: launch script for Claude Code on Amazon Bedrock**

A teammate who uses Claude Code with Amazon Bedrock submitted these lines for the shared launch script:

```bash
export DISABLE_PROMPT_CACHING=1
export ENABLE_PROMPT_CACHING_1H=1
export DISABLE_INSTALL_GITHUB_APP_COMMAND=1
export DISABLE_INTERLEAVED_THINKING=1
claude
```

**Lines 1 and 2 express opposite intentions.** `DISABLE_PROMPT_CACHING=1` turns prompt caching off for all models, and it outranks any per-model caching setting. `ENABLE_PROMPT_CACHING_1H=1` asks for cache entries with a 1-hour TTL (time to live) rather than the default 5 minutes. Please decide which one you mean. If the goal is a longer-lived cache, delete line 1. Line 2 is appropriate for us, since the variable is aimed at users of API keys, Amazon Bedrock, Google Cloud's Agent Platform, Microsoft Foundry and Claude Platform on AWS. Note in the pull request that 1-hour cache writes cost more, because they are billed at a higher rate.

**Line 3 is redundant here.** The variable hides the `/install-github-app` command, but Claude Code already hides that command on third-party providers, namely Amazon Bedrock, Google Cloud's Agent Platform and Microsoft Foundry.

**Line 4 needs a reason.** `DISABLE_INTERLEAVED_THINKING=1` keeps Claude Code from sending the interleaved-thinking beta header. Its purpose is to accommodate an LLM gateway or provider that lacks support for interleaved thinking. Keep it if that describes our route, and remove it otherwise.

Suggested version, assuming that we want the longer TTL and that interleaved thinking is supported:

```bash
export ENABLE_PROMPT_CACHING_1H=1
claude
```